Before removing the beta header from Java file-handling code for the Claude API, check the SDK version in the build. Header-free use of the Claude Files API needs the Anthropic Java SDK at 2.56.0 or newer. From that version on, the Files API is out of beta, and the place to call it is `client.files()` on the SDK client, with no beta header attached. Applications that still send `files-api-2025-04-14`, the header from the beta period, are older code that can be migrated away from it.